# Capacity memo: fitting three MCP servers into one agent

**Request.** Operations wants a single Claude Managed Agents agent (beta, header `managed-agents-2026-04-01`) to use three internal MCP servers. A worker in a self-hosted sandbox would connect to each server and serve its tools as custom tools, meaning tools that our own code runs.

**The count.** An agent's `tools` array holds at most 256 entries. Each wrapped tool takes one entry and the built-in toolset takes one more, which leaves 255 for wrapped tools.

| Item | Entries |
| --- | --- |
| Built-in toolset (`agent_toolset_20260401`) | 1 |
| Inventory server | 120 |
| Shipping server | 95 |
| Facilities server | 60 |
| Total | 276 |

Declaring everything exceeds the cap by 20.

**Trimming.** We should cut more than 20. The name, description, and results of every wrapped tool enter the model's context as untrusted input, so we declare only the tools we intend the agent to use. The workflow needs 40 of them, for 41 entries with the toolset.

**Name collision.** Inventory and Shipping both expose `lookup`, and a tool name must be unique within the agent. We define that wrapper ourselves under a prefixed name such as `shipping_lookup` and have it call the server's original `lookup`.

**Adding tools later.** The spare entries do not fill themselves. The worker reads a server's tool list once when it starts, and it has no way to extend a session that is running. When a server's tools change, we declare them again on the agent, or on an idle session by updating the agent configuration, and then restart the worker.